Keeping an integration backward compatible during the transition between two API versions calls for migration code that accounts for how the schemas differ. Both steps, comparing the schemas across versions and generating the migration code, can be handed to a coding tool. The one that Anthropic credits with this ability in its October 27, 2025 article "How to integrate APIs seamlessly" is Claude Code.